To make a Claude API task finish sooner, a developer has to move one of the quantities that make up its wall-clock time. The application can call the model less often, get each response started earlier, have fewer tokens produced (hidden thinking counts just as displayed thinking does), receive tokens at a higher rate, or spend less time on work outside the model. Those options are the five ways to shorten a task.